After upgrading to Claude Code 2.1.259, an MCP server listed literally in `managed-mcp.json` can start loading even though an allowlist previously filtered it out. Keeping it off requires `deniedMcpServers`. The cause is a narrower scope for the allowlist setting, `allowedMcpServers`, which from that release applies only to servers added by users.